**Q: I'm reading through morning-plant-pulse and want a map. Which supporting files does it load at each step?**

The `morning-plant-pulse` skill in Claude for Manufacturing ties reference files to its three steps:

- **Step 1:** `../data-consolidate/SKILL.md`, for the join and the eight mismatch classes, loaded when the engine cannot run.
- **Step 2:** `../daily-production-report/SKILL.md`, for OEE, the rankings and the reschedule scope boundary.
- **Step 3:** `../../shared/live-dashboard.md` for finding, creating and updating the dashboard, the tool calls and the fallback; `../../shared/contracts/pulse-day-record.md` for every field of the day record and the gap rule; and `reference/operations-dashboard.md` for the Today and Trend panels.